**SSH remote sessions on 3P: version and default state**

SSH remote sessions, which run a Code session's Claude Code engine on a host reached over SSH, need Claude Desktop 1.40609.0 or later in Claude Desktop on third-party (3P). They start out disabled and stay that way until hosts are allowed. The reason is that enabling them sends the inference credential to the hosts that users connect to, unless the credential is a kind that stays on the device. In the disabled state, the environment picker lists no SSH host, and connecting to a saved host is refused.